`storage_bucket_required` is an error that an Enterprise Frontier Safeguards (EFS) request can return on Claude Models on Google Cloud (Google managed). EFS is a beta feature that stores retained prompts and responses in the platform's own Cloud Storage bucket. When this error appears, check two things: that the bucket saved for the request's region is active, and that you turned on EFS for the Google Cloud project.